`anthropic-java-aws` and `anthropic-java-bedrock` are distinct cloud artifacts of the Anthropic Java SDK. The one for Claude Platform on AWS is `anthropic-java-aws`. Neither replaces the base library: a project keeps its `anthropic-java` dependency and lists the cloud artifact beside it with an identical version number. With the base line below, `anthropic-java-aws` is added at `3.24.0`, and `anthropic-java-bedrock` would be added in the same manner.

```groovy
implementation("com.anthropic:anthropic-java:3.24.0")
```